**Q: What is the docx-js.md file in the Resume Generator demo for?**

It is a tutorial on generating Word documents in code. The file lives at `resume-generator/.claude/skills/docx/docx-js.md` in Anthropic's claude-agent-sdk-demos GitHub repository, as part of the docx skill that ships with the Resume Generator demo. Titled "DOCX Library Tutorial", it teaches how to generate .docx files with JavaScript or TypeScript using the `docx` library, which is the library the demo uses to produce a one-page resume.

The tutorial opens with an instruction to its reader: "Read this entire document before starting." It explains that critical formatting rules and common pitfalls are covered throughout, and it warns that skipping sections may result in corrupted files or rendering issues.